A director at a small charity asks Claude for a fundraising presentation. She expects her board to want different colors next quarter, and her assistant will need to change wording in PowerPoint without dragging loose text boxes around.

The pptx skill in Anthropic's anthropics/skills repository covers this case by default. When Claude creates a new deck with the pptxgenjs library, the skill tells it to build a "structured deck", meaning one built on a theme, layouts, placeholders and sections. The reason given is practical: such a deck can be restyled in one place and edited in PowerPoint without fighting it.

The rule applies to every new deck, with one exception. If the user asks for a quick throwaway, the structure can be skipped. The director has asked for something she will keep revising, so her deck gets the theme, layouts, placeholders and sections.